Once a Claude Managed Agents session exists, its top-level system prompt cannot be changed, because the agent definition's `system` field holds for the whole life of the session. What a client can do is add to the system context. An additional `role: "system"` turn, privileged and layered on top of the original prompt without overwriting it, comes from sending a `system.message` event, provided the agent's primary model supports that event.